**Worked example: a capped Managed Agents session with a mounted file in C#**

A developer has a Claude Managed Agents agent and an environment. She wants the agent to work on a file uploaded through the Files API, and she wants a $25.00 budget on the run. The variables `agent`, `environment` and `meta` hold the agent, the environment and the uploaded file's metadata. The call is a beta method of the Anthropic C# SDK.

```csharp
using Anthropic.Models.Beta.Sessions;

var session = await client.Beta.Sessions.Create(new()
{
    Agent = agent.ID,
    EnvironmentID = environment.ID,
    AsyncTools = new BetaManagedAgentsSessionAsyncToolsEnabledParams(),
    Budget = new() { MaxListCost = new() { Amount = "2500", Currency = "USD" } },
    Resources = [new BetaManagedAgentsFileResourceParams { FileID = meta.ID }],
});
Console.WriteLine($"Trace: https://platform.claude.com/workspaces/default/agents/sessions/{session.ID}");
```

`Agent` and `EnvironmentID` point to existing resources by ID, and `AsyncTools` switches on async tools for the session.

The budget goes in `MaxListCost`. Its `Amount` is a string counted in cents, which is why $25.00 is written `"2500"`. She includes it in this call because a session that already exists cannot be given a budget.

`Resources` mounts the upload. The list contains a `BetaManagedAgentsFileResourceParams` whose `FileID` is the ID of the uploaded file.

The final line prints a link to the session's trace. The path segment `default` is right for her because her API key is in the Default workspace. With a key from any other workspace, she would put that workspace's ID in its place.